"We aren't encrypting credentials on this sandbox, so can I drop that line?" asks a developer who is trimming the Kubernetes setup for a museum audio-guide prototype. The prototype runs on a self-hosted Claude Managed Agents server with a new PostgreSQL database and `store.allow_unencrypted_credentials` set to `true`, which lets the server store credentials in plain text.

The line has to stay. On Kubernetes, the Secret that holds the server's keys must have an entry named `CMA_STORE__CREDENTIALS_ENCRYPTION_KEY`. The value can be empty, but the entry must be present. An empty value suits only a deployment that can run without a key. If the database has ever had a key, `git.allowed_hostnames` is set, or OAuth credentials are stored without a secret manager, the entry needs a real key: 32 random bytes in base64.